**I paused a subagent on self-hosted Claude Managed Agents and checked every session in its list, yet its tool calls are still happening. Where are they coming from?**

Probably from a coordinator, meaning an agent that uses yours as a subagent. Pausing the subagent leaves the coordinator's session unpaused. That session's sandbox can retain its access, and the subagent's calls can begin or complete even at `paused`.

You didn't see these sessions because the list of an agent's sessions omits those belonging to coordinators. Look for sessions that have your agent in `agent.multiagent` (`Agent.Multiagent` in the C# and Go SDKs), and pause each coordinator that owns one.